**Diff views and git filters in Claude Code 2.1.348**

Diff views in Claude Code changed in version 2.1.348 for three kinds of session: sandboxed, cloud and Remote Control. In those sessions, a diff view shows no content for files that the repository's own git filters change. The changelog's example is notebooks under `nbstripout`, whose diffs appear without content in these sessions.